Suppose a ticketing company operates an MCP server, and a customer's agent in Claude Managed Agents has to call it as itself. The company's OAuth token endpoint receives a grant from Anthropic, checks it, and answers with an access token for the MCP server. This mechanism is called a workload authorization grant. Because it's a beta feature that isn't open by default, the company first fills in the request form at https://claude.com/form/workload-authorization-grants.